**MCP connectors in Claude Commerce Agents**

Anthropic's commerce-agents repository includes no MCP connectors. The shopping agent and the merchant agent reach a business's systems through the backend interfaces, `StorefrontBackend` and `MerchantBackend`. When an official connector is the source of record, it becomes the integration target. The README names three groups: analytics warehouses (Snowflake, BigQuery, Databricks, Amplitude), finance (Stripe, Square, PayPal, QuickBooks) and delivery (Slack, Google Drive, Gmail).